**Q: Why is skill-creator asking me about edge cases and example files instead of getting on with the test prompts?**

It is following its "Interview and Research" step. The `skill-creator` skill in anthropics/claude-plugins-official tells Claude to ask proactively about edge cases, input/output formats, example files, success criteria and dependencies, and to wait to write test prompts until those are ironed out.

Claude is also meant to do its own homework in this step. It checks the available MCPs and, if they are useful for research such as searching docs, finding similar skills or looking up best practices, it researches in parallel via subagents when they're available and inline otherwise. The stated aim is to come prepared with context and reduce the burden on the user.